**Q: My inbox is absolutely buried in sale announcements and marketing mail, and I keep putting off dealing with it. Can Claude help me dig out, and which version of it would I use?**

Claude in Chrome is the product to reach for, since cleaning up promotional emails is one of its listed uses. Claude Academy presents the task as a use case titled "Clean up promotional emails" and marks it at 15 minutes. To find it, open academy.claude.com/use-cases and look under the heading "More ways to use Claude," which is where the Claude in Chrome examples are gathered.